# Decision Guide: Script, Reference or Asset?

A skill for Claude is a package with a required SKILL.md file and optional bundled resources in `scripts/`, `references/` and `assets/`. The skill-creator skill, found in the financial-analysis plugin of Anthropic's financial-services repository, offers examples that help in choosing among the three. In each one, the deciding clue is the work that gets repeated.

**Is the same code re-written on every request?** Store a script. The example is a `pdf-editor` skill for "Help me rotate this PDF," where the recurring rotation code becomes `scripts/rotate_pdf.py`.

**Is the same information re-discovered on every request?** Store a reference. For a `big-query` skill answering "How many users have logged in today?", the BigQuery table schemas and relationships have to be found again each time, so `references/schema.md` documents the schemas.

**Does the output need the same boilerplate every time?** Store an asset. A `frontend-webapp-builder` skill serving "Build me a todo app" keeps its boilerplate HTML/React project files in an `assets/hello-world/` template.

**Does the material have to come from the user?** Implementation begins with these reusable files, and the skill-creator skill notes that this may require user input. For a `brand-guidelines` skill, the user may need to provide brand assets or templates for `assets/`, or documentation for `references/`.

**Was a script added?** Then it must be tested by actually running it, to confirm that it has no bugs and that its output matches what is expected. When there are many similar scripts, a representative sample is enough, which balances confidence that they all work against time to completion.